**`max_turns=5` and memory tool calls**

The argument `max_turns=5` set the turn limit of the `run_conversation_loop` function in session 2 of the Python Claude Cookbook tutorial "Memory & context management with Claude Sonnet 4.6" (May 22, 2025). Calls to the memory tool, Claude's file store under `/memories`, counted as turns of that loop. Turns 1 and 2 were `view` calls and turn 3 was a `str_replace` call, with no review text in any of them. Claude Sonnet 4.6 delivered its review on turn 4 and the corrected code on turn 5.